**Gmail is on the email list in Claude for Financial Advisors. Does Claude treat it as hooked up?**

Not on that basis. In Anthropic's Claude for Financial Advisors plugin, the email connector list (`partials/connectors/email-examples.md`) names Gmail and Microsoft 365, and it "says which systems exist, never which are connected." The file instructs Claude that a single check settles whether one of them is connected in the current session: looking for that system's tools. The rule applies in both directions, since Claude is told never to report a system as connected, or as not connected, because it appears on the list. If an advisor asks whether Gmail is available, the instruction is to look for Gmail's tools in that session and answer from what turns up.